When an MCP server is ready for review, with the submission guidelines read and the security and compatibility standards met, it still has to be handed in. The address for that is claude.ai/directory/manage. This page is the developer portal for the Connectors Directory, the catalog of MCP servers that works across claude.ai, Claude Desktop, Claude Mobile, Claude Code, and Cowork.